**Before spending weeks on a proposal**

Amara's team patched around an awkward token problem in their Model Context Protocol (MCP) deployment, and she is ready to write a long specification proposal to fix it for everyone.

She should first pitch the problem to the MCP Authorization Interest Group, which puts two standing questions to every pitch before anyone invests in a SEP. The first is whether the problem is worth solving: there should be real deployment demand, and the gap should lie in the protocol, not in a single product. The second is whether it belongs here. The right home could be the core specification, an official extension in the ext-auth repository, an unofficial extension, or an upstream standards body. Amara prepares by collecting evidence of demand and checking whether her trouble comes from one vendor's product alone.